`https_proxy` and `no_proxy`, in lowercase, are the extra variables to set when Claude Code's gRPC telemetry should travel through a proxy that accepts `http://` connections. On macOS and Linux the gRPC exporter ignores the uppercase names.

* `https_proxy` holds the proxy's `http://` URL. Claude Code's other requests then use this value as well.
* `no_proxy` holds every host from your `NO_PROXY` list, comma-separated, without spaces, ports, or `*`.